An IT helpdesk bot drafts long remediation plans with Claude Sonnet 5.6 and can call tools that reset accounts. Its developer wrote one shortcut: when there is nothing left to continue, run whatever tool calls arrived and mark the ticket done.

That shortcut is unsafe with Resumable Messages, the beta (header `resumption-2026-10-08`) that lets one assistant turn span several requests. A response without an `available` resumption token only means that resuming is over. It does not say that the turn finished normally. Check `stop_reason`, because six values each need their own handling: `tool_use`, `refusal`, `model_context_window_exceeded`, `max_tokens`, `server_timeout` and `pause_turn`. Three of these (`max_tokens`, `server_timeout` and `pause_turn`) are stops where the API can pause the turn, but they can also reach the app with no token.

One rule matters most for this bot: when `stop_reason` is `refusal`, do not run the tool calls in that response.